`ant` commands, client SDK calls, and calls made through Anthropic's libraries have one thing in common: the developer is calling the Claude API personally. The developer's script or program sends each request and handles each response that comes back. Claude Code, the Claude Agent SDK, and Claude Managed Agents work at a higher level. These three provide the agent loop, the execution of tools, and the runtime. Choosing between the two groups comes down to who runs the loop, the developer's own code or an Anthropic agent product.